# Design Note: Plugin Commands and a Team's Own Skill in Claude Cowork

**Context.** Claude Academy's "Competitive teardown and heuristic audit" is a design use case of around 10 minutes in Claude Cowork. Its output is an evidence-backed teardown of competitor flows, scored against heuristics (usability principles). Three slash commands come up in it, and they have two different origins.

**Shipped with the Design plugin.** `/design-critique` comes already structured to review a screen for usability, hierarchy and consistency. `/design-system` is for auditing, documenting or extending a design system.

**Made by the user.** `/heuristic-audit` is a skill of the user's own, created from a task already carried out with Claude. The user first explains the team's rules, for instance the severity scale and the steal/avoid framing (which competitor patterns to adopt and which to stay away from). Then comes the request:

```
Make what we've done in this task so far into a skill called /heuristic-audit.
```

Reviewing the skill is the next step, along with saving it if Claude hasn't already. After those few minutes of conversation, the skill runs with the team's standards.

**Which to use.** Structured feedback on a screen is a job for `/design-critique`, and design system work goes to `/design-system`. Scoring competitors by the team's rubric belongs to `/heuristic-audit`.

**Why the custom skill is shared.** It carries the rubric, severity scale and steal/avoid framing. Once teammates have it, every designer and PM rates competitors identically, and results in the quarterly review can be compared like with like.